To establish a value baseline for an agent use case, Anthropic's forward deployed engineers recommend recording volume, cycle time, error rate, and the working team's own quality measure, whatever it is. They gather this while watching the workflow from start to finish and noting each step along with the systems and tools involved. The setting they suggest for this work, in the discovery step of their December 2026 agent playbook, is a series of deep-dive sessions with engineers and business subject matter experts.